The Self-exec entry of `/status` in a Claude Code session shows the launch command that Claude Code resolved from the corporate launcher value, whether that value came from `CLAUDE_CODE_PROCESS_WRAPPER` (v2.1.208 or later) or the `processWrapper` setting (v2.1.210 or later). The entry also warns when the running background service doesn't match that command. From the shell, the same information comes from:

```bash
claude daemon status
```

The shell command still reports it after the variable is unset, when `/status` no longer shows the entry.